Tomasz runs support operations for a booking site, and the dashboard his team built shows only "400" whenever a prompt-size check fails. Every failure looks alike, so someone has to rerun the request by hand to learn more.

The check calls the Claude API's token-counting endpoint, `POST /v1/messages/count_tokens`, which gives more detail than the status line. Its specific error codes appear in the response body at `error.details.error_code`. Many of them share status 400, among them `tool_name_conflict`, `media_processing_failed` and `organization_on_hold`, so the status alone cannot tell them apart. The fix is to log `error.details.error_code` next to the HTTP status.

The handler still needs a fallback branch. As with every method of the Claude API, this endpoint can also return the general HTTP errors, apart from its own listed codes.